A bookkeeper who pushes blockchain transactions into the company's accounting software suspects that some entries never arrived. She also needs the period's totals for her manager. She wonders where each of these would appear in an automatic summary of her export. The tres-report-analyzer skill, from the TRES Finance plugin for Claude Code, defines two categories of its findings format that cover both needs when Claude summarizes a TRES Finance XLSX report. Red flags come first, when there are any, and consist of failed checks, large discrepancies, missing data and failed syncs. A sync that did not go through belongs there. Key metrics come second and are what the skill calls "the headline numbers": total value, count, and gains/losses. The bookkeeper would look under red flags for the missing entries and under key metrics for the totals her manager asked for.